**Wrapper script around the Claude Code self-hosted runner, passes a hardcoded list of env vars. What has to be on it now?**

Three variables need to be there. Claude Code 2.1.339 (December 7, 2026) changed which variables a self-hosted runner wrapper script must pass on, and a fixed list now needs these:

```
SESSION_INGRESS_URL
CLAUDE_RUNNER_API_BASE_URL
CLAUDE_CODE_RUNNER_FORWARDER_ORIGIN
```

The requirement concerns wrappers like yours, which forward only the variables they name. If the list was written for a runner older than 2.1.339, compare it with these three names and add whichever are missing so the script passes them along.